A controller at a crypto fund wants to know why most of her exports run on the first try while a few come back blank, fail or never finish.

The tres-report-create skill, part of the TRES Finance plugin for Claude Code, singles out three reports. Every TRES Finance export normally takes `exportFormat`, `exportName`, `currency` and `outputFormat`, but these three need more:

- `ROLLUP_BREAKDOWN` needs `identifier_In`, the rollup parent hashes to decompose. Without it, the report is empty.
- `COST_BASIS_INVENTORY` needs exactly one asset-class id in `children_Asset_AssetClass_In`. With none or several, it finishes with `status: ERROR`.
- `ARCHIVED_BALANCES` needs an existing commit snapshot for the target date. Without one, it stays pending.

The first two gaps are closed by adding a parameter. The third is a data prerequisite, and for arbitrary dates the skill prefers `HISTORICAL_BALANCE`.